**Approving new network hosts from sandboxed commands**

So that Claude would try a request instead of treating any unlisted host as blocked, and so that the user could approve hosts as they came up, Claude Code removed some information from what it tells Claude. In the August 25, 2026 release, 2.1.243, the allowed network hosts were dropped from the sandboxed Bash tool prompt.